**We're choosing a cloud for our Claude app. Which platforms and models support schema-constrained responses, and can we use them in Managed Agents too?**

The feature is called structured outputs, and every model supports it through the Messages API (`/v1/messages`). You can use it on:

* Claude API
* Amazon Bedrock
* Amazon Bedrock (bedrock-runtime)
* Claude Platform on AWS
* Claude Models on Google Cloud (Anthropic managed)
* Claude Models on Google Cloud (Google managed)
* Microsoft Foundry

Managed Agents is the exception: structured outputs aren't available there. One platform difference affects streaming. With JSON outputs (`output_config.format`), any long string can arrive all at once on Amazon Bedrock or Claude Models on Google Cloud (Google managed).